**Write-only credential setup screens in Claude Tag**

The credential setup screens in Claude Tag, the product that runs Claude in Slack, are write-only. You enter a credential there so that Claude can reach one of your external systems, and once it is saved, the credential is not displayed again. Provisioned credentials are kept in a separate credential store and are not placed in the session sandbox.